Anthropic's article "Fix software bugs faster with Claude" (October 28, 2025) lists four conventional ways to debug: parsing logs and stack traces, reproducing the issue locally, adding instrumentation and redeploying, and reviewing recent code changes. The article grants that these methods work but calls them slow. Each step, it says, needs deep context about the system, plus correlation work that can stretch a 20-minute fix into a 3-hour investigation.